A legal operations analyst keeps his company's agreements in a contract system and a shared document store. He would like to point Claude at a record number rather than download anything.

With the amendment-history skill in the commercial-legal plugin of Anthropic's claude-for-legal repository, two of those routes are not yet offered: input by CLM ID and input by document repository link are both marked "coming soon". Direct upload is the route without that label. The skill accepts multiple files in a single invocation, so he can supply the base agreement and all amendments together:

```
/commercial-legal:amendment-history acme-msa.pdf amendment-1.pdf amendment-2.pdf
```

Should he run the command without providing any documents, the skill tells Claude to ask him for them.